Dmitri runs a release pipeline that already has an OIDC identity from a system outside Anthropic. A new teammate asks him what happens when that pipeline presents its identity, and how far the resulting access reaches.

The answer lies in the Claude API's federation rule, returned by the beta API as a `BetaFederationRule` object. It is an authorization rule that binds an external OIDC identity to Anthropic. The rule evaluates its match conditions and mints an OAuth access token for the resolved target. That token is scoped to a single workspace, one in which the rule is enabled; if the rule is enabled for several, the caller chooses which one at exchange time.

To show the teammate the real configuration, Dmitri calls `GET /v1/organizations/federation_rules/{federation_rule_id}` and points to `match` and `target`. That lookup requires an `org:admin` OAuth access token and does not take Admin API keys.